**Long reports end early and rewording the prompt doesn't help**

*Hi all, first project with the Claude API here. I ask for long reports and some of them just end partway through a paragraph. I keep adding "please finish the whole report" to the prompt with no luck. What am I missing?*

Look at `stop_reason` on one of the short responses. If it is `"max_tokens"`, the output ran into the `max_tokens` limit that your own request set, and the prompt is not what stopped it. There are two remedies: increase `max_tokens`, or use streaming. A check in the TypeScript SDK makes these cases visible:

```typescript
if (response.stop_reason === "max_tokens") {
  console.log("Output hit the max_tokens limit");
}
```

A report that Claude completed naturally shows `"end_turn"` in that same field.